A team lead at a company that uses Claude Code through the Claude Console wants to know how much each developer consumed last month. He has been asking people one at a time, and the answers never add up to the total.

The Console can break usage down per person. On the Cost page or the Usage page, he sets **Group by** to **User**. There is a permission requirement: grouping by user takes a role that can see every member and workspace, such as Admin. If his role doesn't have that visibility, he needs someone who does.

Once the view is grouped, he notices a row called **No user**. That row collects usage that isn't tied to a person, such as a service account's. It explains why the developers' own numbers fell short of the total.